**Q: I'm curious how auto mode in Claude Code checks what a subagent sends back to the agent that launched it. Is the final message just looked at afterwards?**

It used to be. Before Claude Code 2.1.271, a subagent's last message was reviewed after the fact. That release, dated September 14, 2026, changed the route in auto mode: a subagent reported back to its caller through a dedicated hand-back call, and the safety classifier reviewed that call.

The difference lies in what gets reviewed. The report became an explicit call of its own that went through the classifier, replacing the later check on whatever the subagent happened to say last. The change was announced specifically for auto mode.